The lbo-model skill in the model-builder plugin of Anthropic's financial-services GitHub repository includes returns checks for a completed LBO (Leveraged Buyout) model. Its checklist verifies that exit or terminal values are calculated correctly, that cash flow signs are negative for the investment and positive for proceeds, and that the IRR and MOIC formulas reference complete ranges. MOIC is defined in the skill as Total Proceeds / Total Investment. The skill's table of common errors attributes IRR/return errors to wrong signs or incomplete ranges.